A real estate photographer has a messy week in his Cloudinary account: new shots of a house to add, one picture with the wrong name, another to inspect, and a sold property's image to remove. He wants to know which of these single-item chores he could handle from Claude.

The Cloudinary Asset Management MCP Server, listed in the Claude marketplace, includes six tools for working with individual assets, meaning the images, videos, and files kept in Cloudinary. Their names indicate their jobs. Adding a photo corresponds to `upload-asset`, and fixing a name to `asset-rename`. Changing an existing item matches `asset-update`, while looking one up matches `get-asset-details`. Removal is split across two separately named tools, `delete-asset` and `delete-derived-assets`, and the first is the one whose name fits taking down the sold property's image.